**My coworker's "is not a recognized model id" error in Claude Code ended with a "Did you mean" suggestion, but mine just tells me to run /model. Why are they different?**

The hint at the end depends on whether Claude Code finds a close match. When it does, it names the nearest alias or model ID. An app that sends the display name `Sonnet 5` produces this, with the name repeated minus its space:

```text
Model "Sonnet5" is not a recognized model id. Did you mean 'claude-sonnet-5'?
```

If nothing is close enough to suggest, the hint reads `Run /model to see available models.` A session that the Desktop app starts for you words the no-match hint as `Switch to a different model.`